An assistant uploads a client's fund statement, which ends with several pages of legal fine print, and expects a condensed version of that text to appear in the meeting document.

Under the alts-brief skill in Anthropic's Claude for Financial Advisors plugin, none of it appears. The skill keeps every platform's disclaimer, terms and disclosure text out of the brief, whether quoted, paraphrased or summarized, and the same rule applies to the disclosure pages of a statement or export the advisor hands over. No data pull from a platform is asked for that text. Claude is also told never to write disclaimer text itself and never to carry wording forward from another brief. The reason is that a platform's terms are its own and change when it chooses, so a copy in the brief could go out of date.